**Preflight card: go or no-go for an EFS Cloud Storage bucket on Claude Platform**

Use this card before setting up Google Cloud Storage as customer-owned storage for Enterprise Frontier Safeguards (EFS, in beta) on Claude Platform. The setup itself has three parts: check your Google Cloud organization policies, create and test the bucket, and use the bucket in a workspace.

**1. Does everyone know what the bucket provides?** It keeps a workspace's Sealed Safety Data in your own cloud account. That data isn't readable by your team, so don't plan on opening it.

**2. Does the organization have EFS?** Go if the Programs page in the Claude Console shows it with a **Configure** button.

**3. Can the bucket be connected?** Open the Data retention page, select **Organization** at the top, and look under **Connect storage**. Go if **Google Cloud Storage** can be selected. If it can't, hold off on the policy check and contact your Anthropic account team first.

**4. Is the Google Cloud project safe to build in?** No-go if any automation there removes custom roles, grants, or buckets.

**5. Are the tools installed?** You need the Google Cloud CLI and Terraform at version 1.9 or later.

**6. Are the project roles in place?** Project Owner qualifies. So does holding `roles/storage.admin`, `roles/cloudkms.admin`, `roles/iam.roleAdmin`, and `roles/serviceusage.serviceUsageAdmin` together.

**7. Can someone change organization policies?** Policy changes call for `roles/orgpolicy.policyAdmin` on the Google Cloud organization. A Project Owner can pass check 6 and still fail this one, since that role isn't part of Project Owner.

**8. Is an Organization Admin available?** That person gets the setup file in the Claude Console and connects the bucket.